**Review comments on settings for a desktop-automation agent using Claude Fable 5.2**

A pull request adds these application-level Python constants for an agent that calls the Claude API directly:

```python
EXECUTOR_MODEL = "claude-fable-5-2"
ADVISOR_MODEL = "claude-opus-5-6"
COMPUTER_TOOL = "computer_20251124"
TOOL_CHOICE = "any"
PREFILL_REPLY = True
```

**`ADVISOR_MODEL`.** With the advisor tool, the executor is the model doing the task and the advisor is the model it consults. A Claude Fable 5.2 executor accepts exactly two advisors, `claude-fable-5-2` and `claude-mythos-5-2`. The second is open only to verified organizations.

**`COMPUTER_TOOL`.** This earlier computer use tool gets a 400 from Claude Fable 5.2 on every platform except Amazon Bedrock. The replacement is `computer_toolset_20260801`.

**`TOOL_CHOICE`.** The value `any` forces a tool call, and forced `tool_choice` returns a 400 on Claude Fable 5.2, as on Claude Fable 5.1, whose API surface it keeps.

**`PREFILL_REPLY`.** Claude Fable 5.2 does not support prefill, meaning a supplied start to the assistant's reply, or sampling parameters.

```python
EXECUTOR_MODEL = "claude-fable-5-2"
ADVISOR_MODEL = "claude-fable-5-2"
COMPUTER_TOOL = "computer_toolset_20260801"
```

**Still to handle.** Thinking is always on for Claude Fable 5.2 and effort defaults to `high`. The loop needs a branch for the `refusal` stop reason. Sizing assumptions carry over from Claude Fable 5.1: the same tokenizer, 1M context, 128K max output and a 512-token cache minimum.

**If the agent is reused in other organizations.** Claude Fable 5.2 is a Covered Model requiring 30-day retention, so a zero-data-retention organization gets `400 invalid_request_error`, and a CMEK organization cannot use structured outputs with it.